A communications officer at a science museum notices that AI assistant answers about her exhibits come with links. Some point to the museum's site and others to blogs, and she can't tell whether the linked pages back up what the answers say. In the AI Visibility - Automations.app plugin from the Claude marketplace, the relevant skill is `ai-visibility-citation-map`. The listing says it analyzes visible citations and linked source domains, the websites that an answer's links lead to, while separating attribution, mention and actual support. These are three different things: an answer can credit a site, it can merely name one, or the linked material can really bear out the claim. The skill keeps them apart, which addresses her doubt. Its stated scope is the citations that are visible.